When Claude Managed Agents (CMA) sessions run in Kubernetes sandbox pods, two credential limits apply to each pod. First, the environment key (`ANTHROPIC_ENVIRONMENT_KEY`) is never in it, because only the dispatcher ever has that key. Second, nothing available to the pod's `worker` container is accepted by the dispatcher. The component that keeps the key and gives each session its pod is `cma-dispatcher`.